**Lecture notes: three exceptions to SemVer in the `anthropic` Python package**

Semantic Versioning, or SemVer (https://semver.org/spec/v2.0.0.html), numbers releases as major, minor and patch, and reserves backward-incompatible changes for major versions. The Anthropic Python SDK, a client library for the Claude API, generally keeps to these conventions. The word "generally" matters, because certain backward-incompatible changes may be published as minor versions. They fall into three groups.

*Type-only changes.* Static types are the annotations that a type checker reads without running the program. When a change alters those types alone and runtime behavior does not break, it is eligible for a minor release. A project could therefore run as before while its type checker raises new complaints.

*Undocumented internals.* Some parts of the library are technically public, in that application code can reach them, yet they were never intended or documented for external use. These may change incompatibly in a minor version. Code built on them has no major version bump to warn it.

*Low-impact changes.* The last group is defined by expected reach: changes that should not affect the vast majority of users in practice. An application with unusual usage may still be among the few that notice.

The two kinds of upgrade should be kept apart in planning. A major upgrade is the one that brings a new Claude API version, the version under which requests are made. A minor upgrade does not play that role, but it cannot be assumed fully compatible either, since any of the three groups above may be in it.